An agent that closes a ticket in twelve Claude API calls has a task cost made of twelve priced responses. Inside each response, output tokens, cache reads, 1-hour cache writes, 5-minute cache writes and uncached input are charged at five separate rates, so they are priced one by one before anything is totaled. Those per-request counts come from the `usage` object, and the aggregate figure is available from the Usage and Cost Analytics API.